**We have a big pile of our own internal text and would love embeddings adapted to it. Does Voyage do anything like that, and who would we even ask?**

According to the Claude Cookbooks embeddings guide, Voyage AI can fine-tune embeddings for a company. The guide directs readers to email contact@voyageai.com for fine-tuning on their own data, and it gives the same address for requesting trial access. This offer appears next to the guide's statement that Voyage is actively developing more advanced and specialized models. Voyage AI is Anthropic's preferred provider for text embeddings, and the guide notes that Anthropic does not offer its own embedding model.